`BetaClaudeTagSettingSource` is the beta Claude Tag API type that names the settings level a value comes from. It is a union of six types, three of which are named in its signature, and more types can be added:

```
BetaClaudeTagSettingSource = BetaClaudeTagSlackChannelSettingSource or BetaClaudeTagSlackWorkspaceSettingSource or BetaClaudeTagSlackParentChannelSettingSource or 3 more
```